`ConsoleSpanExporterFactory` creates an OpenTelemetry exporter for PHP that prints spans to the console. Wrapped in a `SimpleSpanProcessor` and passed to a `TracerProvider`, it yields a provider that prints each span from the Anthropic PHP SDK once that provider is registered ahead of the Claude API calls being traced.

```php
use OpenTelemetry\SDK\Trace\SpanExporter\ConsoleSpanExporterFactory;
use OpenTelemetry\SDK\Trace\SpanProcessor\SimpleSpanProcessor;
use OpenTelemetry\SDK\Trace\TracerProvider;

$tracerProvider = new TracerProvider(
    new SimpleSpanProcessor((new ConsoleSpanExporterFactory())->create()),
);
```